A museum cataloguing agent pulls up one object record after another, and its developer plans to have the oldest records removed from the prompt in small, frequent trims. The app also relies on prompt caching to hold costs down.

Those two goals interact. Tool result clearing (`clear_tool_uses_20250919`), a beta context editing strategy on the Claude API, invalidates cached prompt prefixes whenever it clears content. Every clearing brings cache write costs, although the requests that follow can reuse the newly cached prefix. A trim that removes very little is a poor bargain, and `clear_at_least` addresses that by ensuring a minimum number of tokens is cleared each time. For `claude-opus-5-6` in Python, the arguments to `client.beta.messages.create` include:

```python
betas=["context-management-2025-06-27"],
context_management={
    "edits": [
        {
            "type": "clear_tool_uses_20250919",
            "trigger": {"type": "input_tokens", "value": 30000},
            "clear_at_least": {"type": "input_tokens", "value": 5000},
        }
    ]
},
```

The minimum should be large enough to make the cache invalidation worthwhile.